**Briefing: what a Turkish bank and a legal AI company said about AWS AI Factories**

**Background.** Claude via AWS AI Factories serves Claude through Amazon Bedrock inside an AWS AI Factory located in the customer's data center. Inference runs entirely on that infrastructure, which keeps prompts and outputs on premises. Anthropic built the offering for regulated and sovereign workloads, meaning customers who need dedicated compute, work in a highly regulated industry, or fall under strict data sovereignty laws that require on-premises data. Two companies commented in Anthropic's announcement.

**Akbank (banking, Türkiye).** By its own account, Akbank, like other banks in Türkiye, "operates under strict local regulations on where its systems and data must reside." The bank said it sees significant potential for Claude running on AWS in its data centers, naming faster resolution of customer requests and better risk management. It described AWS AI Factories as "an important opportunity to build the sovereign infrastructure we need in Türkiye."

**Forlex (AI for the legal sector).** According to Forlex, law firms in Brazil face strict professional confidentiality obligations and data protection rules, so many need sensitive client data to stay within their own data centers. Forlex said that AWS's expertise in deploying and operating AI Factories makes it "a natural next step in our partnership." The company expects this to let it bring frontier AI like Claude to high-stakes legal work "without compromising data sovereignty."

**Reading the statements.** Akbank's constraint concerns where its own systems and data sit. Forlex's concerns the confidential information of the law firms it serves.